Priya, a security analyst, edited an AWS role's trust policy to exclude an agent, then watched Claude keep making successful AWS calls. She also noticed that requests from three different Slack threads sat under a single CloudTrail session.

Both observations are expected with Claude Tag's federated agent access. Once Claude has signed in to the role, it reuses the AWS credentials for the same agent for up to an hour. Several threads can therefore share one CloudTrail session, and changing the trust policy has no effect on credentials that Claude already holds.

Priya's edit meets Claude at its next sign-in. That happens when the credentials are close to expiring, or within about five minutes if AWS keeps responding to requests with 403.